After inheriting a Terraform repository, Luis finds a skill ID with no comment beside it. He can't tell whether his predecessor wrote that skill or whether it came from Anthropic.

The `anthropic_beta_skill` data source of the Anthropic Terraform provider (public beta) reports this in its read-only `source` attribute. That attribute is a nested object, and its `type` string says where the Skill comes from. Four values are possible. `"custom"` means authored by the platform user and private to their workspace. `"anthropic"` means published by Anthropic, shared and read-only. `"anthropic_example"` marks an Anthropic-published sample Skill, and `"plugin"` marks a Skill resolved from an installed plugin.

```hcl
data "anthropic_beta_skill" "inherited" {
  skill_id = var.skill_id
}

output "origin" {
  value = data.anthropic_beta_skill.inherited.source.type
}
```

If the output reads `"custom"`, a platform user authored the skill and it is private to their workspace.